**Q: List the GitHub Actions workflows in riv2025-long-horizon-coding-agent-demo. What does each do?**

The archived anthropics/riv2025-long-horizon-coding-agent-demo repository has five workflows in `.github/workflows/`:

1. `issue-poller.yml` is a cron job that finds approved issues every 5 minutes.
2. `agent-builder.yml` invokes the session on AWS Bedrock AgentCore, the container runtime for the agent.
3. `deploy-preview.yml` runs on push, then builds and deploys to CloudFront.
4. `deploy-infrastructure.yml` deploys CDK stack changes.
5. `stop-agent-on-close.yml` kills the session when the issue is closed.

The AgentCore session itself is started by a Boto3 script, `.github/scripts/invoke_agent.py`, which `agent-builder.yml` uses. An approved issue here means one that a team admin has marked with a 🚀 reaction.